**Q: Where did Anthropic suggest starting if I want more distinctive interfaces out of Claude?**

Three resources were named in Anthropic's November 12, 2025 article "Improving frontend design through Skills." For getting started, it pointed developers to Anthropic's frontend design cookbook and to the frontend design plugin in Claude Code, which was new at the time. For developers who want to create their own frontend skills, meaning documents of design guidance that Claude loads when a task calls for them, it recommended skill-creator. The authors' stated aim was for Claude to generate distinctive interfaces without per-request prompt engineering.